# Rillet Plugin Tools Compared: Create and Delete

The Rillet plugin in the Claude marketplace links Claude to a Rillet general ledger so that it can search, analyze and act on a user's Rillet ERP (enterprise resource planning) data. Its listing shows tools whose names mostly start with `create` or `delete`. The table sets twelve creation tools beside ten deletion tools by the kind of record they name. A dash means only that the tools shown here include no matching name.

| Record | Creation tool | Deletion tool |
|---|---|---|
| Bill | `create_a_bill` | `delete_a_bill` |
| Bill payment | `create_a_bill_payment` | `delete_a_bill_payment` |
| Charge | – | `delete_a_charge` |
| Contract | `create_a_contract` | `delete_a_contract` |
| Credit memo | `create_a_credit_memo` | `delete_a_credit_memo` |
| Customer | `create_a_customer` | `delete_a_customer` |
| Field | `create_field` | – |
| Field value | `create_field_value` | – |
| Invoice | `create_an_invoice` | – |
| Invoice payment | `create_an_invoice_payment` | – |
| Product | `create_a_product` | `delete_a_product` |
| Reimbursement | – | `delete_a_reimbursement` |
| Usage record | – | `delete_a_usage_record` |
| Vendor | `create_a_vendor` | `delete_a_vendor` |
| Vendor credit | `create_a_vendor_credit` | – |

Seven record types appear in both columns: bills, bill payments, contracts, credit memos, customers, products and vendors. The names mostly put an article after the verb, with "an" before invoice, while `create_field` and `create_field_value` have no article.

Two further Rillet tools use other verbs. `amend_a_contract` amends a contract, and `apply_vendor_credit` applies a vendor credit. Contracts therefore have tools to create, amend and delete them, and vendor credits have one tool to create them and another to apply them.